**Q: I'm torn between Claude Opus 5.5 and Claude Sonnet 5.6 as the model that takes over existing conversations. Do they differ in which earlier reasoning they can use?**

Only slightly. Both read thinking blocks from Claude Opus 5.5, Opus 5, Sonnet 5.5, and Haiku 5.5, as well as from Opus 4.8, Sonnet 5, Haiku 4.5, and earlier Opus, Sonnet, and Haiku models. The difference is Sonnet 5.6's own blocks: Sonnet 5.6 reads them, and Opus 5.5 can't.

So a switch from Opus 5.5 to Sonnet 5.6 keeps the reasoning, while a switch from Sonnet 5.6 to Opus 5.5 drops Sonnet 5.6's blocks for that request. Neither model reads blocks from Claude Opus 5.6 or from any Claude Fable or Claude Mythos model.